"Three days versus months of trying to build it ourselves" is how Zain Lakhani summarized Pendo's path to production in a Q&A with Anthropic. The Chief AI Officer of the product analytics company pointed to three capabilities that Pendo had earlier been forced to supply itself, namely sandboxing, shared memory and session management. Pendo got all three from Claude Managed Agents, which Lakhani credited for reaching production in about three days.